Run-of-show documents, messages to attendees and reports written after an event all need to stay in line with the event's theme. Claude can help produce each of them when it has the relevant files to work from, such as the contracts with venues, the biographies of speakers and the data on attendees. Those files belong in a Claude project, a workspace with its own knowledge base that every conversation inside it can access, used in this case for event planning.